launch-your-agent, Anthropic's skill for building on Claude Managed Agents, has two requirements. The first is Claude Code, installed and signed in. The second is an Anthropic API key for the user's own account. The key is created during the flow at platform.claude.com → API keys, and it goes into a local `.env` file, never into the chat. On cost, the repository's README says: "Runs cost cents."